**A bare path after `/plugin install` fails**

Typing only a path after `/plugin install` in a Claude Code session, as in `/plugin install <path>`, can produce `Marketplace "<name>" not found`. The corrected command has two parts: the name of the plugin you want, and the path to its marketplace (the catalog that Claude Code installs from) supplied through an option. That option is `--marketplace`, which also appears in the shell command `claude plugin install <plugin> --marketplace <source>`.